**`/model` in Claude Code**

The `/model` command opens the model picker in Claude Code, which is how you switch the model that Claude Code is using:

```
/model
```

If the same model should be used in every session, set it as a default in `.claude/settings.json` instead of choosing it each time.